Leaving prompts and responses on Anthropic-managed storage still gives a Claude Platform organization two things it can change. It can supply the encryption key from its own key management service, and it can turn off Anthropic Human Review. Each of those changes, taken alone, can turn on Access Transparency. The name for this pair of choices is Enterprise Data Controls. Such a workspace is not on Enterprise Frontier Safeguards (EFS, in beta), because EFS requires the organization's own bucket.